**`mcp_server.source` as the basis for trust decisions**

`mcp_server.source`, part of `PreToolUse` hook input for MCP tools in Claude Code v2.1.274 or later, records where the MCP server's definition came from. It is the value on which a hook should base trust decisions. Neither `mcp_server.name` nor the `mcp__<server>__` prefix in the tool name should be used for that purpose. The complete set of `source` values is listed under `McpServerProvenance` in the Agent SDK reference, which also says how to treat a value you don't recognize.